Always-on thinking and a default effort of `medium` set one Sonnet model apart from the version before it. An app built on Claude Sonnet 5.5 could depend on the `high` default without ever naming a level, and it might also switch thinking off. The first habit calls for trying several effort levels and specifying one, and the second can break outright. The model with these behaviors is Claude Sonnet 5.6, released on December 21, 2026, with the ID `claude-sonnet-5-6`.